`LockBits` is the basis of Pattern 8 in the Zoom plugin's UI Integration Guide for Zoom Video SDK Windows (Anthropic's knowledge-work-plugins repository). It locks bitmap memory for direct access so that conversions such as YUV to RGB run efficiently, and the guide describes it as 100x faster than `SetPixel`. The pattern creates a `Format24bppRgb` Bitmap, locks it write-only, writes through `Scan0` and unlocks before returning.

```cpp
Bitmap^ bitmap = gcnew Bitmap(width, height, PixelFormat::Format24bppRgb);
Rectangle rect(0, 0, width, height);
BitmapData^ data = bitmap->LockBits(rect, ImageLockMode::WriteOnly,
                                     PixelFormat::Format24bppRgb);
unsigned char* rgbPtr = (unsigned char*)data->Scan0.ToPointer();
```